**Where, geographically, can I call Claude Platform on AWS? Same places as Bedrock?**

The two follow different rules. Claude Platform on AWS is available in all AWS commercial regions, and the region you pick fills the placeholder in the base URL, `aws-external-anthropic.{region}.api.aws`. The coverage is stated for commercial regions specifically.

Both Amazon Bedrock integrations, `bedrock-mantle` and `bedrock-runtime`, go by the Amazon Bedrock regions list that AWS publishes in its documentation. That list governs your Bedrock deployments only. If your infrastructure code validates regions against an allowlist copied from Bedrock, revisit it during migration, since region availability is one of the things that changes between the offerings.